Monday's plan at a landscaping firm is to reconnect Claude to the crew scheduling server, since the old link was retired on Friday after a leak. The developer is drafting the message to Anthropic and wants it to be complete.

The retired link was a research preview MCP tunnel in claude.ai, archived permanently as part of the leak response. Setting up a new tunnel requires access to MCP tunnels. The detail to recall is what the old tunnel's page displayed. An organization without that access sees a **Tunnel token** instead of a banner or a **Beta token**. If the page showed no banner, the message notifying the Anthropic account team about the leak should also ask for access to MCP tunnels, because the replacement tunnel can't be set up without it.